Tomasz, a researcher, runs a literature-review agent and wants his own Python function to create a results folder as the session gets going. He would rather keep the logic in Python than write a shell script for it.

The Python Claude Agent SDK has no `SessionStart` callback hook. That event is registrable as a callback only in TypeScript, and Python supports it only as a shell command hook in a settings file. To run initialization logic in Python instead, Tomasz uses the first message from `client.receive_response()` as the trigger:

```python
async with ClaudeSDKClient(options=options) as client:
    await client.query("Review the papers in this folder")
    initialized = False
    async for message in client.receive_response():
        if not initialized:
            create_results_folder()  # his own function
            initialized = True
        print(message)
```

The flag makes the setup run once, when the first message arrives.